When Claude narrows a set of binder designs round by round, inexpensive checks are meant to run each time a selection is made, and saving them for the final panel is not the intended workflow. That instruction comes from the Binder Gauntlet guide in the GitHub repository `anthropics/life-sciences`, which ships the checks as part of the `binder-gauntlet` skill for designing de novo miniprotein binders.